A game studio uses Claude for an internal bug-triage tool. It has detached an Amazon S3 bucket from its workspaces, and a developer wants to speed up retirement with a script that wipes everything Anthropic left there.

The script would destroy data. The bucket is customer-owned storage for Enterprise Frontier Safeguards (EFS, in beta) on Claude Platform, and retiring it means deleting its storage destination, Anthropic's record of the bucket. Before that delete, the `slab/` and `media/` prefixes have to be empty in two places: at the bucket's top level and under `safeguards-data/`.

Waiting does most of the work. Once the retention period has ended for the last data sent to the bucket, most of those objects go by themselves within a few days. The developer should delete nothing until then, since an earlier delete loses data and Anthropic sends no warning about it.